The comps-analysis skill, found in the market-researcher plugin of Anthropic's financial-services GitHub repository, gives spreadsheet formulas for valuation multiples in a comparable company analysis. Three core multiples are always included, and two optional ones are added if data is available. EV is Enterprise Value, LTM means last twelve months, and FCF is free cash flow.

```excel
// Core multiples - always include these
EV/Revenue: =[Enterprise Value]/[LTM Revenue]
EV/EBITDA: =[Enterprise Value]/[LTM EBITDA]
P/E Ratio: =[Market Cap]/[Net Income]

// Optional multiples - include if data available
FCF Yield: =[LTM FCF]/[Market Cap]
PEG Ratio: =[P/E]/[Growth Rate %]
```